**My understanding is that the Claude Cookbooks latency notebook doesn't just chase speed but also checks answer quality. True?**

True. The Latency optimization recipe in the Claude Cookbooks (anthropics/claude-cookbooks on GitHub), found at `latency_optimization/latency_optimization.ipynb`, works through the latency levers on an agent. It measures three things: time to first token, task time and accuracy. With those measurements, the aim is to pick the fastest configuration that clears your quality bar, which is the standard you as the developer set. A configuration that is faster but falls below that bar is not the one the recipe would have you choose.